Reviewing a pull request for a model-railway hobby forum, a maintainer sees an HTTP wrapper whose comments note how data is handled for each path it calls. The contributor has filled in the comment for `/v1/sessions` and left the agent and environment paths blank, unsure whether they differ.

The wrapper supports a scheduled deployment, the Claude Managed Agents beta feature that starts agent sessions on a cron schedule, and one comment can cover all three paths. The Managed Agents data-handling status applies to `/v1/agents`, `/v1/sessions` and `/v1/environments` alike. They are not eligible for HIPAA. They are also not eligible for zero data retention (ZDR), apart from self-hosted Managed Agents under Legacy ZDR. For sessions, the comment can add that transcripts persist until they are deleted.